While building a server for the Model Context Protocol (MCP), Tomasz sketched an idea for how the protocol itself could handle his case more cleanly. He wants to test it against the people who work on the specification before writing anything formal.

The MCP Contributor Discord, at discord.gg/modelcontextprotocol, is where that conversation belongs. It exists for real-time coordination among people working on the protocol and its projects, including working group, interest group and SDK discussion. Discussion of the protocol and its design starts there, as do ideas, feature requests and questions.

Tomasz can join the server and post his sketch in `#general`, the project-wide channel, or in the channel of the relevant group. He should not count on a reply by a deadline, since responses on the Discord are best-effort.